A 200% rise in code output per engineer over one year turned code review into a bottleneck at Anthropic, according to the company's announcement of March 9, 2026. Customers told Anthropic of a similar problem, with developers stretched thin and many pull requests skimmed instead of read in depth. Wanting a reviewer it could trust on each pull request, Anthropic built Code Review for Claude Code.